**Two requests: one to display, one to save?**

*Hey folks, my Rust chat tool shows Claude's answer as it arrives, and I also want the finished message stored in the history. A friend said I'd need a streaming call for the display plus a regular call for the full message. Really?*

One request covers both. The Claude API Rust SDK has `accumulate()` for this purpose: it makes a stream put together the final message while it keeps yielding events.

```rust
let mut stream = client.messages().create_stream(params).accumulate().await?;
while let Some(event) = stream.try_next().await? {
    if let Some(text) = event.text_delta() {
        print!("{text}");
    }
}
let message = stream.final_message().await?;
```

The loop supplies incremental text for your display, and `message` is the complete reply for your history. Keep `accumulate()` before `.await`.